**Textbook passage: the private end of an MCP tunnel**

An MCP tunnel gives Claude access to an MCP server that has no public port open. The feature is a research preview on Claude Platform, with access requested at https://claude.com/form/mcp-tunnels, and Claude Enterprise customers have separate documentation. To demonstrate the idea, the quickstart supplies a small Python server that plays the part of the private system.

```python
from mcp.server import MCPServer

mcp = MCPServer("hello-server")


@mcp.tool()
def hello(name: str = "world") -> str:
    """Say hello to someone."""
    return f"Hello, {name}!"


if __name__ == "__main__":
    mcp.run(transport="streamable-http", host="0.0.0.0", port=9000, stateless_http=True)
```

The program offers exactly one tool. The `@mcp.tool()` decorator registers `hello`, which takes a string `name` defaulting to `"world"` and returns a string. The last line chooses the `streamable-http` transport, binds to `0.0.0.0` on port 9000, and passes `stateless_http=True`.

Docker Compose runs the script, saved as `hello_server.py`, on a stock Python image:

```yaml
  hello-mcp:
    image: python:3.13-slim
    working_dir: /app
    volumes:
      - ./hello_server.py:/app/hello_server.py:ro
    command: sh -c "pip install --quiet mcp && python hello_server.py"
    restart: unless-stopped
```

The script is mounted read-only into the working directory `/app`. The start command installs the `mcp` package with pip and then runs the file.

This service is one of three in the Compose file. The remaining two, `mcp-proxy` and `cloudflared`, make up what is called the tunnel stack, and `hello-mcp` runs alongside them. The `restart: unless-stopped` policy seen above is applied to every one of the three services.